**Decision Guide: Does mcp-server-fhir Fit the Job?**

mcp-server-fhir is the local stdio MCP server in the `anthropics/healthcare` repository. These questions show where it applies.

*Is the endpoint supported?* Any SMART-on-FHIR R4 endpoint qualifies, including Epic, Oracle Health (Cerner), MEDITECH, athenahealth, OpenEMR, HAPI and other conformant servers. Login relies on the SMART client_id that the organization registered with its electronic health record (EHR) system.

*Is the work an evaluation?* The server is experimental and pre-release, built for evaluation against test or sandbox FHIR servers. It is not validated for clinical use.

*Is a sandbox needed?* `launch.smarthealthit.org` answers without auth at the bare `/v/r4/fhir` URL. Testing a SMART login against it requires a sim-encoded `iss` taken from its launcher UI.

*Must records change?* `create_resource(type, body)` and `update_resource(type, id, body)` exist, both annotated `destructiveHint`. They return 403 unless `connect()` received a write scope like `user/*.cruds`, and they should never target a production EHR. Deleting is unsupported, because the server has no DELETE.

*Is a bulk pull required?* The server does not offer `$export`. It reads one resource at a time, within the clinician's auth only.

*Do notes arrive as RTF?* The decoder is a minimal group-aware strip that handles cp1252, `\uN` and `\bin`, not a full parser. Ordinary EHR note bodies suit it, while nested tables and fields degrade to plain text.

*Does a document come in several renditions?* The choice of tool decides which one is used: `get_document_content` takes the text rendition, and `save_document_for_extraction` takes the binary rendition.